A content editor at an accounting firm, Hannah, has a blank editorial calendar and a suspicion that two rival firms are publishing things her clients want. She needs to know where her publishing and theirs differ. The Content Gap Analysis, the fourth part of the brief produced by the competitive-brief skill in Anthropic's marketing plugin (knowledge-work-plugins repository), addresses that question from three angles.

First come topics: those that competitors cover and she does not, or the reverse. Second are content formats that competitors use and she could adopt. Third are keywords or themes, comparing the ones competitors own with the opportunities they have missed.

Because the topic comparison runs both ways, Hannah also sees subjects where her firm publishes and the rivals do not. She starts by running `/competitive-brief` with the two firms' names.